Each Monday, a supermarket chain's data engineer loads Claude Enterprise figures into a warehouse. This week the activity table received zero rows, and the per-person cost table failed to join against the employee list because the email column was empty.

Both loads use the Claude Enterprise Analytics API, reached in the Python SDK through `client.beta.organization.analytics`. Two of its responses differ on API version `2026-10-21`, which newer SDK and CLI releases send by default:

| Response | Old field | New field |
| --- | --- | --- |
| Activity summaries | `summaries` | `data` |
| Per-user usage and cost reports | `actor.email` | `actor.email_address` |

The old fields are simply absent and no error is returned, which explains why the pipeline finished without complaint. The loader should iterate over `data` for activity summaries and take the join column from `actor.email_address` in both the usage report and the cost report.